A transit authority's developer asked for a credential that could only read labels, planning to extend it once the sync job was ready to write them to claude.ai projects. That plan doesn't work on Claude Enterprise.

The project tag endpoints (beta, header value `ce-project-tags-2026-10-09`) take an Enterprise Admin API key, and a scope can't be added to an Admin API key later. The primary owner creates the key in claude.ai, in the organization that holds the projects. The developer should list every needed scope in the request to the primary owner:

* `read:project_tags` for `GET` requests
* `write:project_tags` for `POST` requests
* `read:analytics` if project IDs will come from the Analytics API

The sync job reads tag keys, sets values such as `CC-4410`, and pulls project IDs from the Analytics API, so it needs all three.